**Update Claude Desktop before restricting sign-in on centrally configured computers**

At an insurance company, Mei's team delivers the Claude app's configuration to employee computers through the Enterprise Admin Console. Many machines are a few releases behind. Her next change is to stop staff from signing in with accounts outside the company, and she is deciding what order to do things in.

The update has to come first. The sign-in restriction is `forceLoginOrgUUID` in the Claude Desktop policy, set to the company's claude.ai organization ID. On versions earlier than Claude Desktop v2.37337.0, the app ignores the configuration delivered by the Enterprise Admin Console once that key is set. Mei's plan therefore runs in two stages: bring every computer to v2.37337.0 or later, and only then deploy `forceLoginOrgUUID`, after confirming that the ID matches the one in claude.ai admin settings.